Sending an operator instruction as a system-role entry in `messages` to a model that cannot take it gets the request rejected. Mid-conversation system messages, which have the form `{"role": "system", "content": ...}`, are available on some models of the Claude API and not on others. A developer debugging a failed call can recognize this case by its status code, 400, and by the wording of the message, which reads `role 'system' is not supported on this model`. The `model` argument is the thing to check.